**In my pipeline, Claude builds a draft spreadsheet, a person reviews it for twenty minutes or so, and then Claude makes edits. I'm worried the sandbox gets thrown away during that gap. Does it?**

Your draft survives the review. When a container used by the Claude API's code execution tool has been inactive for about 5 minutes, it is checkpointed, meaning it is set aside in a restorable form and not discarded. Your edit request brings it back if it passes the container's ID, taken from the earlier response's `container` object, in the top-level `container` parameter.

One boundary applies: the restoring request has to arrive within 30 days of the container's creation. Twenty minutes is well inside that window. Past the 30 days, the container has expired and a request referencing it returns an error.